**`data` rows in Get Token Usage By Dimension**

`data` is the array of usage rows returned by Get Token Usage By Dimension, the beta Claude API endpoint `GET /v1/organizations/analytics/usage`. Every row has four fields: `starting_at` and `ending_at` mark the period it covers, `group` holds its dimension values, and `usage` holds its token metrics. The row below is shortened to one dimension and one metric:

```json
{
  "ending_at": "2026-10-01T00:00:00Z",
  "group": { "model": "claude-opus-5-5" },
  "starting_at": "2026-09-01T00:00:00Z",
  "usage": { "total_tokens": 5375500 }
}
```